Scanning for vulnerabilities, validating the results, and patching them can all happen directly inside Claude Code, with all of the code staying in the user's own environment. Anthropic offers this as a beta that is open to every Claude Code user. The tool that provides it is the Claude Security plugin for Claude Code.